**Writing a Claude skill's instructions: phases, examples and limits**

The instructions in a SKILL.md file, which defines a custom skill for Claude, should break complex workflows into discrete phases with clear inputs and outputs, says Anthropic's guide to creating Skills. They should include concrete examples showing correct usage and specify what the skill cannot do, which prevents misuse and manages expectations. The SKILL.md file can also include additional reference files and assets that give more clarity about what the agent should do once the skill is triggered.